The `[review]` flag is the inline marker that the policy-starter skill, in the ai-governance-legal plugin of Anthropic's claude-for-legal GitHub repository, uses for choices left to a person. In the substantive rules of a draft AI usage policy, it goes on every specific threshold, number, named tool, named vendor or escalation contact. The skill's example rule includes this sentence:

"Use of such data in [approved firm-licensed tools] `[review — list tools]` is permitted subject to the data handling section."